**API usage paused on the 22nd. Are we stuck until the 1st?**

*Build tier, Claude Models on Google Cloud (Anthropic managed). Nobody here set a budget, yet it looks like we reached some cap.*

You've most likely reached your tier's monthly spend cap. Start, Build, and Scale each come with one, and once you hit it, API usage stays paused until the next month begins.

To get access back earlier or lift the cap, request higher limits. On the Claude Console's **Rate limits** page, click **Request higher limits** and state in the use-case field that you need a higher monthly spend cap. With HIPAA readiness, a zero data retention arrangement, or customer-managed encryption keys turned on, the form isn't usable, so contact your Anthropic account representative or sales.